The CloudFormation template doubles as a specification for teams that create Enterprise Frontier Safeguards (beta) customer-owned storage on Amazon S3 with their own tooling. To get it and the values that go with it:

1. Open the **Create in AWS** step of the Claude Console's **Connect storage** dialog.
2. Select **CloudFormation** to download the template.
3. Select **Your own tooling**, and note the external ID and the role ARNs.

Copy every setting, including the lifecycle rules, S3 Inventory configurations, and bucket policy, because **Test setup** checks parts of your setup against the template.